# Questions and answers: usage limits in the middle of a Claude Code task

**Does Claude stop the moment I hit my claude.ai plan's 5-hour limit?**
Not necessarily. Claude can carry on for a short while to get to a stopping point, drawing on a wrap-up allowance that is charged against your weekly limit. A line beginning `Usage limit reached · wrapping up` shows under the prompt meanwhile. When the allowance is over, your options are `/usage-credits` at the Claude Code prompt or waiting for the reset.

**Can I shorten the wait?**
In an interactive session signed in with a claude.ai subscription, Claude Code v2.1.234 or later waits and continues automatically after the reset. Three actions during that wait make it recheck usage and resume at once if there is some: completing `/usage-credits`, signing back in after `/upgrade`, and switching models with `/model`. An upgrade or purchase made separately in your browser triggers no check. Model settings that run plan mode on a different model, `opusplan` among them, wait for the reset instead.

**Will the continued task finish unattended?**
It might not. Claude Code asks for permissions exactly as it normally would, so the task can be sitting at a prompt when you get back. It can also hit the limit again, which begins another wait.

**How many times will it continue by itself?**
Three. After that, the notification `Automatic continue stopped after repeated usage-limit hits` appears, and `/rate-limit-options` lets you pick what happens next. A new prompt from you resets the count, and so does picking a wait from that menu.

**Is a `/goal` exempt from that cap?**
No. A `/goal` or a session-scoped scheduled task that runs through several reset windows also stops after three continuations.